**Say we finish the migration and end up with one main agent. Five teams used to own five subagents, so who owns what now? I'm worried everyone will be editing the same prompt.**

Anthropic's single agent loop kit, which helps move a multi-agent system toward one agent loop, recommends a split for keeping the result healthy. One small team owns the system prompt and the shared eval, the common test set that changes are scored on. Each domain team owns its own skills. In your case, the five teams would each look after the skills for their domain, while the prompt stays with one small team. The kit's `05-upkeep.md` step covers settling ownership.